**Our FHIR server answers 400 both for a stale ETag on If-Match and for an unrecognized status value. Fine to leave it?**

No. The fhir-developer skill in Anthropic's Claude for Healthcare plugin names both as common mistakes. When the ETag a client sends in the If-Match header doesn't match, the response should be `412 Precondition Failed`. When a field holds an invalid enum value, meaning a value outside its allowed set, the response should be `422 Unprocessable Entity`. The skill uses 422 for missing required fields as well, so an Observation with no `status` and one with an invalid `status` get the same code. Its status table assigns `400 Bad Request` to malformed JSON and a wrong `resourceType`.